# Troubleshooting: a Claude Desktop Code session is missing from your phone or browser

**Symptom.** A local or SSH session is open in the Code tab of Claude Desktop, but you can't find it in the session list at claude.ai/code or in the Claude app on another device.

**Cause.** Local and SSH sessions reach your other devices only once Remote Control connects them. After that, they appear at claude.ai/code and in the Claude apps on devices signed in to your claude.ai account.

**Check the state.** Open the session details panel and look at the **Environment** card. The **Remote Control** switch there shows whether the session is connected.

**Fix one session.** Turn on that session's **Remote Control** switch, or type this in its prompt box:

```text
/remote-control
```

**Fix new sessions.** Whether a new session connects as it starts follows the **Use Remote Control from your phone and other devices** dropdown, under **Settings > Code** or **Settings > Claude Code**. New Desktop sessions connect with **Only continue existing sessions** or **Continue and start new sessions**, and don't connect with **Off** or **Only start new sessions**.

**If new sessions still behave unexpectedly.** Two rules involve the `remoteControlAtStartup` setting:

- When it is `false` in managed settings, new sessions don't connect automatically based on the dropdown.
- Until you save a choice in the dropdown, Desktop takes the value of `remoteControlAtStartup` from your user or managed settings.